Nadia's CI step runs `claude -p`, Claude Code's non-interactive mode, with a linter tool supplied by a plugin. The tool failed to start because of a missing dependency. She fixed it and reran the step five minutes later, but Claude still worked without the linter.

The linter is a stdio Model Context Protocol (MCP) server. After a stdio server's first connection fails in a `claude -p` run, Claude continues without its tools, and retrying means starting the run again. When a plugin provides the server, new runs skip the connection for 15 minutes after a failure. Nadia's rerun fell inside that window, and a run started after the 15 minutes tries the connection again.

In an Agent SDK session, Claude likewise continues without the tools after a failed first connection, and the developer retries by reconnecting the server from code.